The tres-invoice-bill-matching skill, part of the TRES Finance plugin for Claude Code, acts according to how many ERPs are connected. With none, it tells the user to connect one at https://app.tres.finance/settings/integrations and stops. With exactly one, it uses that ERP implicitly and mentions "Matching against {companyName} ({integratedApp}).", which names the company and the app. With several, it asks the user which to use, because different ERPs have separate invoice and bill stores.